**Q: Reviewing a PR that adds OpenTelemetry to a Go service using the Anthropic SDK. What has to be registered on `otel`, and does timing matter?**

Look for two registrations, one for the tracer provider and one for the propagator:

```go
otel.SetTracerProvider(provider)
otel.SetTextMapPropagator(propagation.TraceContext{})

client := anthropic.NewClient()
```

The second line is easy to miss. OpenTelemetry for Go has no default propagator, and without it the SDK sends no `traceparent` header, which keeps Claude API spans out of the trace.

Timing does matter: the tracer provider must be registered before the first SDK call that should be traced. If the PR makes a Claude call that it wants traced earlier in startup than `otel.SetTracerProvider`, ask for the registration to move up.